Tomás recently joined a team that owns a production service. He learns by typing rather than watching, but he worries that in a live online session he will get stuck on an early step and fall behind with nobody to ask.

In the Virtual Claude Code Workshop, presented by Anthropic with Tenex, the work is hands-on from the first minute, and help is on the call. The goal is to take a ticket to a pull request (PR), a proposed code change submitted for review, in 90 minutes. Attendees move through four steps:

1. Clone the repository.
2. Trace the code.
3. Build the feature.
4. Open the PR.

Engineers from both Anthropic and Tenex are on the call to unblock attendees. If Tomás stalls while tracing the code or building the feature, those are the people there to get him moving again.